The manual loop is the hand-written alternative to the beta tool runner in Anthropic's Go SDK for the Claude API: the application executes tool calls and returns their results itself. It fits when a person has to approve a tool call before it runs, when the code needs custom logging, or when execution is conditional. Without such a need, the tool runner is the recommended choice.